**Review comments on a file-change logger (code execution tool, Claude API, Python SDK)**

Submitted code:

```python
tools = [{"type": "code_execution_20250825", "name": "sandbox"}]

for item in response.content:
    if item.type == "text_editor_code_execution_tool_result":
        print(item.content.lines)
```

**Comment 1: restore the tool name.** `name` must be `code_execution`. The definition has only two fields, both fixed, and `type` is the one that selects the version.

**Comment 2: `lines` belongs to one result type.** The `text_editor_code_execution` sub-tool answers each command with a different shape. Only `text_editor_code_execution_str_replace_result` has `lines`, a diff with `-` and `+` prefixes, alongside `old_start`, `old_lines`, `new_start` and `new_lines`. A create result carries `is_file_update`. A view result carries `file_type`, `content`, `num_lines`, `start_line` and `total_lines`.

**Comment 3: the log never names the file.** The path lives in the preceding `server_tool_use` block named `text_editor_code_execution`. Its input has `command` and `path`, plus `file_text` for `create`, or `old_str` and `new_str` for `str_replace`; `view` takes just the path.

**Comment 4: record the container.** Responses in which Claude ran code have a top-level `container` object with `id` and `expires_at`. Sending that ID in the top-level `container` parameter lets a later request work in the same container.

Suggested revision:

```python
tools = [{"type": "code_execution_20250825", "name": "code_execution"}]

for item in response.content:
    if item.type == "server_tool_use" and item.name == "text_editor_code_execution":
        print(item.input["command"], item.input["path"])
    elif item.type == "text_editor_code_execution_tool_result":
        result = item.content
        if result.type == "text_editor_code_execution_str_replace_result":
            print("\n".join(result.lines))
        elif result.type == "text_editor_code_execution_create_result":
            print("existed before:", result.is_file_update)
        elif result.type == "text_editor_code_execution_view_result":
            print(result.num_lines, "of", result.total_lines, "lines")
```